**In Python, how can I print just our web search rate limits without the long run of model entries?**

Pass `group_type`. It is an optional query parameter on both list endpoints of Claude Platform's Rate Limits API, the organization one and the workspace one, and it narrows the response to a single category. With an Admin API key in `ANTHROPIC_API_KEY`:

```python
client = anthropic.Anthropic()

rate_limits = client.organization.rate_limits.list(group_type="web_search")

for entry in rate_limits:
    models = f" ({', '.join(entry.models)})" if entry.models else ""
    print(f"{entry.group.type}{models}")
    for limit in entry.limits:
        print(f"  {limit.type}: {limit.value}")
```

Iterating fetches more pages automatically. Each entry exposes `entry.group.type`, `entry.models` and `entry.limits`, and every limit has a `type` and a `value`. Use `group_type="batch"` for batch limits in the same way.